**Q: I'd guess the road trip planner spells out each hostname instead of using wildcards for safety reasons. Correct?**

Correct. The road trip planner quickstart for Claude Managed Agents lists exact hosts in both of its allowlists: the environment's `networking.allowed_hosts`, which limits what the sandbox can reach, and each vault credential's `networking.allowed_hosts`, which limits where the secret may replace its placeholder. The risk sits with the credential. A wildcard there would allow the real key to be substituted into a request to a host you did not intend, so the app names each host explicitly.